When a term ends, a language school's admin script clears away the setup that its Claude agents used for marking essays. This term the setup won't go away, and a few of the marking runs that were started with it still exist.

Those runs are the reason. In Claude Managed Agents, the setup is an environment (its ID begins with `env_`) and each run is a session created with that environment's ID. Deleting an environment works only if no sessions reference it. The call in the Anthropic Go SDK:

```go
_, err = client.Beta.Environments.Delete(ctx, environment.ID, anthropic.BetaEnvironmentDeleteParams{})
if err != nil {
    panic(err)
}
```

Sessions have their own removal call, `client.Beta.Sessions.Delete`. If the school wants the remaining sessions to keep going, `client.Beta.Environments.Archive` is the alternative: the environment becomes read-only and existing sessions continue.